**I've never run nf-core/sarek before. Is there a trial run I can do before I feed it my own samples, and how long will I be waiting?**

Yes. The sarek reference in the nextflow-development skill of Anthropic's Bio-Research plugin gives this test command for version 3.7.1:

```bash
nextflow run nf-core/sarek -r 3.7.1 -profile test,docker --outdir test_sarek
```

It combines the `test` and `docker` profiles and sets `test_sarek` as the output directory. By the reference's estimate, the run takes about 20 minutes, and it is expected to create aligned BAMs and variant calls.